**Project `defaultMode` cannot raise permissions after `←`**

A `defaultMode` in a project's `.claude/settings.json` or `.claude/settings.local.json` is refused by Claude Code when it selects a more permissive mode than the session you came from was in. This applies to sessions dispatched from an agent view (research preview) opened with `←`, which backgrounds your current session. For example, dispatching from a plan-mode session into a directory whose `.claude/settings.json` sets `defaultMode` to `acceptEdits` starts the new session in plan mode. With that `defaultMode` moved to `~/.claude/settings.json`, the new session starts in `acceptEdits`.